"How to integrate APIs seamlessly," Anthropic's guide of October 27, 2025, recommends three measures for handling API version and schema changes, where a schema is the structure of the API's data. The first is implementing versioned clients that support multiple API versions simultaneously. The second is using schema validation to catch breaking changes early. The third is creating adapter layers that translate between old and new response formats.